**Tenant IDs when declaring Claude-issued support**

A connector that identifies customer workspaces by tenant ID, carried in `aud_tenant`, has an extra choice to make if it accepts identity assertions issued by Claude. Its developer decides between **Required** and **Optional** while declaring Enterprise Managed Auth support in the Claude developer portal, after selecting **Claude-issued** as an identity source. The setting that holds this choice is **Tenant ID field in Claude-issued setup**. Enterprise Managed Auth connects users automatically for organizations on Claude Team and Enterprise plans.